Two limits bind how Anthropic, PBC may use work contributed to its Terraform project: the use may not be contrary to the public benefit, and it may not be inconsistent with the company's bylaws in effect when the contribution was made. Anthropic accepts these limits in return for the contributor accepting terms that cover both present and future submissions. The exchange is written into the Anthropic Terraform project's Individual Contributor License Agreement (CLA), version 2.2.